Token exchange into a workspace can be rejected even after a workload identity federation rule was successfully enabled there. One cause is that the rule's target service account is not a member of that workspace; it counts as a member implicitly only in the default workspace. The gap can go unnoticed at enablement because the Claude API's Add Federation Rule Workspace endpoint (`POST /v1/organizations/federation_rules/{federation_rule_id}/workspaces`) performs no membership check on the target service account.